**A client is eager to connect their own bucket for Enterprise Frontier Safeguards this week. Can we wire up their bucket and key now and sort out approval afterward?**

That reverses the sequence. With Enterprise Frontier Safeguards (EFS) for customer traffic (beta), you first onboard the customer and carry the process through to Anthropic's approval. Setting up the customer's bucket and key comes after that.

Eligibility applies here no matter what your product looks like. A customer who holds their own bucket and key must be eligible for EFS even if your offering is non-promptable, meaning that end users can't send open-ended prompts and get open-ended output. Your company's one-time organization setup, covering terms, bucket and workspaces, comes before any of these steps.